Priyanka is packaging her team's release-notes procedure as a Claude Code plugin skill. Her draft keeps switching subjects: one line addresses the reader, the next tells Claude what to do, and a third describes what the user might do. She wants one consistent voice.

The skill-development skill in Anthropic's plugin-dev toolkit for Claude Code asks for objective, instructional language. Each sentence should name the action and leave out the actor. It marks these lines as correct:

```
Parse the frontmatter using sed.
Extract fields with grep.
Validate values before use.
```

And these as incorrect:

```
You can parse the frontmatter...
Claude should extract fields...
The user might validate values...
```

All three wrong versions open with a person ("You", "Claude", "The user"). Priyanka rewrites each line to start with the verb, so the text focuses on what to do rather than who should do it.